The manual path of Anthropic's MCP tunnel Helm chart (Claude Platform, research preview) moves all credential work to the person deploying it. That person takes the tunnel token from the Claude Console, generates a certificate authority (CA) and a server certificate, registers the CA in the Console, and loads the credentials into the cluster as Kubernetes Secrets. Besides `helm` and `kubectl`, the path calls for `openssl` at version 1.1.1 or later. Programmatic access through Workload Identity Federation is the recommended alternative.